A platform engineer named Tomás is making an internal catalog page that shows each tool an outside server offers. He wonders which details he can count on for every entry and which may be missing.

In the beta Messages API of the Claude Platform, `BetaMCPTool` describes a tool as an MCP server lists it: its name on that server, its description, and its input schema.

```
BetaMCPTool object
  input_schema: map[unknown]
  name: string
  description: optional string
```

Because `name` and `input_schema` are not optional, Tomás can build his catalog rows around them. The `description` string is optional, so his page needs to handle tools that arrive without one. The related type `BetaMCPToolParam` is described in the same words, as a tool the way an MCP server lists it.